**Q: Code review dispute: my lead says an instruction sent as a system-role message inside `messages` is weaker than the "real" system prompt in the Claude Messages API. True?**

No. A mid-conversation message with `"role": "system"` carries the same authority as the top-level `system` field. What separates them is timing. The top-level field holds instructions that should apply from the first turn, while the system-role message is for instructions that start to apply partway through a conversation. The system-role message also works only on supported models, and it goes right after a user turn. If your team searches for the top-level field across SDKs, expect different spellings: Ruby calls it `system_`, and C# and Go call it `System`.